The `system` prompt of a Claude Managed Agents coordinator (beta, multiagent sessions) should tell it how to delegate: what to hand off and to whom, how many subagents to run at once, what to keep, and what is too small to delegate. The coordinator is the agent that spawns the others. An example `system` argument in the Python SDK:

```python
system="Send each source to a Researcher, four at a time. Keep the final summary for yourself. Do quick single-step lookups yourself instead of delegating them."
```